**Q: If system prompt instructions get ignored over a long run, where should mandatory agent behavior live?**

In the harness, meaning the environment of memory, tools, skills and guardrails around the agent. The Outtake team, which built the Recon Agent cyber investigator on Claude, concluded that prompts provide flexibility when needed, while hardcoding where possible ensures stability. Their method is to identify what the agent should do every single time and make it part of the guardrails. "Pull these things out of the prompt and put them into the harness," said Jack Hayford, engineering lead for Outtake's agent platform, in Anthropic's July 22, 2026 article. He added that the agent then no longer has to think about those steps and has more context space and attention for areas where it can thrive.